The compaction call in Anthropic's Python keep-tail example (Claude API, beta) shares its method, `model`, `system=SYSTEM` prompt and beta with the ordinary conversation turns. It differs in using `max_tokens=16000` rather than the ordinary 8192, in sending only the `older` messages before the cut, and in adding the `compaction` argument.

```python
summary = client.beta.messages.create(
    model="claude-opus-5-6",
    max_tokens=16000,
    system=SYSTEM,
    betas=["compact-2026-09-04"],
    messages=older,
    compaction={"type": "summarize"},
)
```